How Foundry support reaches a project depends on the language, because each Anthropic SDK delivers it as a platform-specific package or as a client class. For Claude in Microsoft Foundry, a Go, C# or TypeScript codebase pulls in a package with Foundry in its name. The Go command is `go get github.com/anthropics/anthropic-sdk-go/v2/foundry`. A C# project runs `dotnet add package Anthropic.Foundry`. TypeScript developers run `npm install @anthropic-ai/foundry-sdk`.